Extended thinking differs from other thinking on Claude Platform in one defining way: the developer attaches a token budget, `budget_tokens`, to every request. Claude does its reasoning against that budget, and the answer begins afterward. The feature is legacy and deprecated, a special case of thinking built for earlier models. Its purpose is to obtain thinking from a model on which adaptive thinking, the recommended alternative, isn't available. Claude 4.7 and later models reject it with a 400 error.